# How to roll out the built-in browser in Claude Desktop on third-party (3P)

The built-in browser adds a **Browser** pane to tasks and Code sessions in Claude Desktop on 3P. It is off by default, so an administrator has to turn it on. Organizations that manage the app from the Enterprise Admin Console turn the browser on from the console and don't use these steps.

1. **Set the key.** In the managed configuration, give `builtinBrowserEnabled` the value `true`. The in-app configuration window shows the setting under **Built-in browser**, in the **Capabilities** section.
2. **Put the key in the right place.** When devices use a bootstrap server, the key belongs in the configuration that the server returns. A value that exists only on the device leaves the browser off.
3. **Open the firewall for one host.** Allow `releases.claude.com`, which the app needs for its site safety check. When a check can't be completed, the user can continue browsing the site, but Claude can neither read it nor act on it.
4. **Set limits.** Review when Claude acts on a site without asking the user, and restrict sites if the organization needs that.
5. **Restart Claude Desktop.** The browser turns on only after the restart.

Existing network controls keep working in the pane. Each page loads directly from the user's device, which means the organization's proxy, firewall, and DNS filtering apply to it.